A wedding videographer has a two-hour ceremony recording on his drive. He wants to know which actions in Claude would get it sent in for clipping and later passed along to his business partner. The OpusClip plugin for Claude, which makes short clips from long videos, lists tools for uploads and projects:

```
opusclip_create_upload_link
opusclip_submit_project
opusclip_list_projects
opusclip_share_project
```

The names line up with his needs. For getting footage in, there are `opusclip_create_upload_link` and `opusclip_submit_project`; OpusClip accepts a video file or a YouTube URL for AI clipping. For seeing the projects he has, the list offers `opusclip_list_projects`. His question about the business partner points to `opusclip_share_project`. The marketplace listing names these tools but shows no parameters for them.